Paying a higher base rate does not buy a bigger context window or longer output among four Claude models: all of them have 1M tokens of context and a synchronous Messages API output limit of 128K tokens. Per million input and output tokens, prices start from $0.10 and $0.50 for Claude Haiku 5.5. They rise to $2 and $10 for Claude Sonnet 5.6, then $4 and $20 for Claude Opus 5.6, and reach $8 and $40 for Claude Fable 5.2.